Up to ten times more content can fit in a Claude project on a paid plan (Pro, Max, Ultra, Team, or Enterprise) without a drop in the quality of the answers. The 10x figure is an upper bound on the expansion in capacity. What makes the larger knowledge base possible is retrieval augmented generation, or RAG, which has Claude pull the relevant information from the project's documents when it answers a question.